**Cache-read billing for Claude Fable 5 to Claude Opus 4.8 fallback**

Cache-read billing on fallback prices the Claude Opus 4.8 input tokens of a retry after a Claude Fable 5 classifier block as if they had already been cached. For these Opus 4.8 tokens that means 10% of the base input-token price. Switching models is normally billed as a cache write, at 1.25× the base input cost with the 5-minute TTL or 2× with the 60-minute TTL. Server-side fallback applies the lower rate automatically; an application without it must redeem a fallback credit token.